Objection deadlines, place-of-compliance limits, privilege-log requirements and cost-shifting are not fixed across subpoenas. They shift with the forum (the federal rule FRCP 45 or a state equivalent, which itself varies between states), with local rules and court-specific standing orders, and with whether the subpoena is for trial, deposition or document production. That is the jurisdiction caveat in claude-for-legal's `/subpoena-triage` skill, which says: "Every rule output here is a starting-point heuristic — confirm currency and the local variant before asserting in writing."